The weekly-prep-brief skill in the partner-built Common Room plugin has a rule for busy weeks, which its briefing guide lists as "7+ meetings in a week". At that count, Claude is to ask whether to prioritize full research for specific accounts or to run abbreviated prep for all of them. The default is full research for strategic accounts, which the guide describes as large accounts with high ARR (annual recurring revenue).